**Memory folders vanished after a minute of inactivity**

*I left a self-hosted Claude Managed Agents session alone for a bit, then looked in `/mnt/memory/` and the store directories were gone. Did something crash?*

That is most likely normal teardown. The self-hosted worker (beta) runs a final memory sync when the session ends, or when it stays idle for the worker's idle limit, which is 60 seconds by default. After that sync, the worker removes the store directories it created.

The final sync can take up to 60 seconds. Any change that hasn't been uploaded by then is lost. Whatever did upload lives in the memory store, which holds the lasting copy of each memory.